`role_type` is a field in the payload of a Zoom Cobrowse SDK JWT (JSON Web Token), and it sets the participant's role in a collaborative browsing session. The value 1 means customer and the value 2 means agent. In the Zoom plugin's get-started example, the field is filled from the `roleType` argument of `generateCobrowseToken`:

```javascript
role_type: roleType,  // 1 = customer, 2 = agent
```